Claude Code's built-in Bash sandbox applies Seatbelt or bubblewrap isolation to individual commands. The same isolation can instead surround a whole process, which for Claude Code means that hooks, MCP servers, and the session's tools become constrained together with shell commands. The package that provides this whole-process wrapping is the sandbox runtime, `@anthropic-ai/sandbox-runtime`. Be aware that its configuration format may change over time, because it is a beta research preview.